**Q: Am I right that the healthcare plugin's contracts engine has no build step? I changed the server code and can't find anything to compile.**

Yes. In the anthropics/healthcare repository, the contracts engine is the MCP server at `servers/documents/src/index.mjs`, written as plain runnable `.mjs`. There is no bundle, so the source is the shipped artifact and edits to `src` are live immediately. You can still typecheck it. From the contracts skill's directory, run:

```
cd ../../servers/documents && bun run check
```

That command runs tsc over the `.mjs` files through checkJs. The contracts `verify` skill adds that most changes can be exercised without a full /contracts session, by speaking JSON-RPC to the server over stdio.